**Q: I'm going all in on deferred loading: browser members, custom tools, even the search tool. Anything that has to stay loaded?**

Yes, the tool search tool. With `browser_toolset_20260801` or `computer_toolset_20260801` (client toolsets on the Claude Messages API), once every enabled member has `defer_loading` set in `configs`, the toolset can be surfaced only by a tool search tool that is not deferred itself. Declare one, such as `tool_search_tool_regex_20251119` or `tool_search_tool_bm25_20251119`, in that same request and leave it non-deferred.

Check your prompt caching as well. Deferred definitions aren't included in the cached prefix, so `cache_control` shouldn't be on a toolset entry whose members defer. Move the breakpoint to a tool that isn't deferred.